**Troubleshooting: questions about finishing a switch to annual billing on a Claude Team plan**

These entries are for Owners and Primary Owners who are changing a Claude Team plan from a monthly subscription to an annual one.

**I clicked the button to switch, but I am not sure that the change is complete.**
The button that starts the switch leads to a confirmation screen, and one more action is required there. Click "Confirm subscription" on that screen to finish moving the Team plan to annual billing. If you left the screen without clicking it, you have not completed the last step.

**I expected the annual plan to begin when the current month ends.**
The timing works differently. Once the switch is confirmed, the new annual Team plan begins right away. If the start date matters to you, click "Confirm subscription" on the day that you want the annual plan to start.

**We still had time left on the monthly plan when the annual plan began.**
Leftover time is accounted for. You are credited for any unused time on the previous monthly Team plan. The immediate start and the credit go together: the annual plan takes over at once, and the part of the monthly plan that had not been used comes back as a credit.